Before committing to a vendor, an engineer building a bot that books community tennis courts online wants to read working code that connects Claude to a real browser or desktop.

Several partners that publish drivers for the beta browser and computer toolsets in Anthropic's Python and TypeScript SDKs keep code on GitHub. A driver is the component that operates the browser or desktop while the SDK passes it Claude's calls. The engineer can look in three places:

- The Browser Use quickstart, in the `browser-use/browser-use` repository under `examples/integrations/toolsets-for-claude`.
- The Browserbase toolset, in the `browserbase/claude-cua-toolset` repository.
- The E2B example, in the `e2b-dev/e2b-cookbook` repository under `examples/anthropic-computer-use-orangehrm-js`.

If he runs any driver against more than a throwaway browser, he should first write a URL policy and use a profile that isn't signed in to accounts he wouldn't hand to Claude.